**Q: Getting "Bot JID not found" for my Zoom app. I suspect it's because I never switched on the Chatbot feature. Is that it?**

Your suspicion is correct. According to the Zoom plugin's Team Chat troubleshooting guide, part of Anthropic's knowledge-work-plugins repository, "Bot JID not found" means the Chatbot feature is not enabled for the app. The Bot JID is the chatbot's address, in a form like `v1abc123xyz@xmpp.zoom.us`. To get it, go to Zoom Marketplace → Your App → Features and toggle **Chatbot** on. The Bot JID will then appear in the **Bot Credentials** section.